**Worked example: reading token rows and code execution rows**

An analyst asks the Claude API's Get Cost By Dimension endpoint for cost split by pricing-related dimensions. The endpoint is in beta, accepts a `read:analytics` or Admin API key, and is not available to organizations with HIPAA readiness enabled.

```bash
curl -G https://api.anthropic.com/v1/organizations/analytics/cost \
    -H 'anthropic-version: 2026-10-21' \
    -H 'anthropic-beta: analytics-usage-cost-2026-08-24' \
    -H "Authorization: Bearer $ANTHROPIC_API_KEY" \
    -d 'starting_at=2026-09-01T00:00:00Z' \
    -d 'group_by[]=cost_type' \
    -d 'group_by[]=model' \
    -d 'group_by[]=context_window' \
    -d 'group_by[]=service_tier' \
    -d 'group_by[]=inference_geo'
```

One row has `cost_type` `tokens`, `model` `claude-opus-5-5`, `context_window` `"0-200k"`, `service_tier` `standard` and `inference_geo` `global`. The context window is a pricing tier whose other value is `"200k-1M"`. The inference region's other value is `us`. Service tiers also include `batch`, `flex`, `flex_discount`, `priority` and `priority_on_demand`. The model name is in the form that the `models[]` filter accepts.

A second row has `cost_type` `code_execution` with null for model, context window and service tier, although all three were grouped. Code execution has no service tier, and it is a case where a grouped row can lack a context-window tier and a specific model. Some flat fees can likewise have a null model. The remaining components are `session_usage` and `web_search`; `cost_type` is null when the combined total is returned.

A third row has a null `inference_geo` because its region is not set. The filter `inference_geos[]=not_available` selects such rows.

`speed`, the inference speed mode (`fast` or `standard`), is null everywhere because the analyst left it out of `group_by[]`.

To go deeper on the first row, the analyst can add `token_type`, which has a value only when `cost_type` is `tokens`: `uncached_input_tokens`, `output_tokens`, `cache_read_input_tokens`, `cache_creation.ephemeral_5m_input_tokens` or `cache_creation.ephemeral_1h_input_tokens`.